Blocked connections in an NVIDIA OpenShell sandbox leave behind drafted rules, which stay inactive unless a person approves them. In the OpenShell quickstart for Claude Managed Agents, the blocked `curl` to `example.com` yields one such draft. According to the `openshell-sandbox` setup skill, the drafts serve as a summary of what got blocked: approving one to get the demo to pass is ruled out, and the gateway's approval mode stays on manual. The drafts for a sandbox are displayed by `openshell rule get "$sandbox" --status pending`.